While filling in an architecture document for a recipe-testing app, a developer reaches a line about what happens to an agent's conversation after a run. He has assumed that the transcript disappears once the agent finishes.

With Claude Managed Agents, in beta, that assumption is wrong. Sessions are stateful resources, and their transcripts persist until you delete them. He should write that transcripts remain stored after the work ends, and that removing one is a deletion his team has to perform.

The same line of the document can record the feature's ZDR status. Claude Managed Agents is not eligible for ZDR, with a single exception: self-hosted Managed Agents under Legacy ZDR. If his recipe app does not use self-hosted Managed Agents under Legacy ZDR, the accurate entry is "not eligible."